Someone who wants to handle projects, tasks, time tracking, budgets and invoicing from a conversation with Claude, and who keeps that work in a Productive workspace, can find a connector for it on the Claude marketplace. The listing is titled Productive, after the agency management platform it links to, and its address is claude.com/marketplace/plugins/productive-io.